**What to display for a message from another agent**

A message from a teammate, a subagent or another Claude Code session needs a sender label and some content on screen. In the TypeScript Agent SDK, take both from the message's `peer` origin when they are there. The content field is not always present, so a fallback is needed: show the message text from `message.content` as plain text, keeping its tags and any notes that Claude Code or the desktop app added. Apply that fallback to all peer messages before Claude Code v2.1.299. The sender label is the origin's `name` field, and the content is its `body` field.

```typescript
function renderPeer(origin: { name?: string; body?: string }, messageText: string) {
  console.log(origin.name);
  console.log(origin.body !== undefined ? origin.body : messageText);
}
```